**My main agent delegates to subagents. Do I get a separate trace for each one that I need to stitch together?**

No stitching is needed. When a Claude Agent SDK agent spawns a subagent through the Agent tool, that call has a `claude_code.tool` span like any other tool call, with a `claude_code.tool.execution` child for the execution. The subagent's own `llm_request` spans (its Claude API calls) and `tool` spans (its tool invocations) nest under that `claude_code.tool.execution` span. The result is that the whole delegation chain, from the parent agent down into the subagent's work, reads as one trace. This depends on beta tracing, enabled with `CLAUDE_CODE_ENHANCED_TELEMETRY_BETA=1`, whose span names may change between releases.